**Q: My `WorktreeCreate` hook prints a path like it always has, but EnterWorktree now rejects it. The path goes through a symlinked folder in my project, if that matters.**

It matters, and it is the cause. Claude Code 2.1.325 (November 13, 2026) changed EnterWorktree to refuse a path from a `WorktreeCreate` hook when that path passes through a symlink (symbolic link) inside the project. The fix is on the hook's side: make it print the real path of the worktree, with the link resolved, instead of the route through the symlinked folder. A hook written before this version may need that update if its output goes through such a link.